**Claude Cowork and Claude Code at T. Rowe Price: a comparison**

T. Rowe Price, a global investment management firm, applies Claude to three areas of its investment process: research, multi-step processes, and tool building. Two Anthropic products are named for this work. Claude Cowork is used in the first two areas, and Claude Code is used in the third.

| Area | Product | Who uses it | What the work is |
|---|---|---|---|
| Research | Claude Cowork | Investment professionals | Synthesizing complex information, which leaves more time for analysis and debate |
| Multi-step processes | Claude Cowork | Teams | Knowledge-intensive tasks where consistency and oversight matter |
| Tool building | Claude Code | Developers | Building and improving tools that support investment and operating teams |

The two Cowork uses differ in emphasis. In research, a professional asks Cowork for a synthesis, and the stated benefit is time freed for analyzing and debating. In multi-step processes, teams work alongside Cowork, and the tasks are marked by a need for consistency and oversight.

Claude Code serves a different group. Its users at T. Rowe Price are developers, and the tools they create or improve go to both investment teams and operating teams.

This split matches how the deployment stood when it was described on September 10, 2026. Portfolio managers and analysts were working with Claude and Claude Cowork on fundamental research, while developers were building investment tools with Claude Code.